Grant writers at a nonprofit keep quizzing a tool about one funder's lengthy call for proposals. The backend glues the instructions, the call and the question into a single string, and the whole thing is processed afresh each time.

Prompt caching in the Claude Messages API reuses the unchanging opening part of a prompt. The large-context pattern splits `system` into two text blocks, instructions first and the document second, and puts the question in `messages`. In Python:

```python
import anthropic

client = anthropic.Anthropic()

response = client.messages.create(
    model="claude-opus-5-6",
    max_tokens=1024,
    system=[
        {"type": "text", "text": "You help grant writers read funding calls."},
        {
            "type": "text",
            "text": "...full text of the call for proposals",
            "cache_control": {"type": "ephemeral"},
        },
    ],
    messages=[{"role": "user", "content": "Which costs are eligible?"}],
)
```

The `cache_control` marker is the breakpoint where the cached prefix ends. Placed on the document block, it caches the entire system message, including the unmarked instruction block before it. The question stays uncached and can change on each request.